**Drafting the logic model section of a proposal**

A nonprofit writing its next proposal can get a starting draft of the logic model section from a diagram it has already worked through. When the program's causal chain exists in chat as boxes joined by arrows, those elements can be converted into paragraphs. The way to do it is to ask Claude for the narrative version of the theory of change that it drew.